**My understanding is that when the Workflow Builder for GoHighLevel plugin edits an existing workflow, I get to see a before-and-after first. Is that so?**

That matches the plugin's listing in the Claude marketplace. The skill involved is change-automation, which changes an existing GoHighLevel workflow and shows the old and new version before the change is saved. The listing gives examples of what it can edit: a message text, a wait, a condition, sending hours, or a step to add or remove. If you ask Workflow Builder for GoHighLevel to reword a message or adjust the sending hours, for instance, the current version and the proposed one are shown ahead of saving.